Four names to strike from a launch shortlist

A startup is adding two helpers to its team workspace: one fixes failing builds and the other drafts meeting follow-ups. Both run on Claude Managed Agents, which is in beta. The product manager's shortlist has "Claude Code Agent" for the first and "Claude Cowork Agent" for the second, since the words seem to describe the jobs.

Both must go. Anthropic's branding guidelines for partners integrating Claude Managed Agents list four names as not allowed: "Claude Code", "Claude Code Agent", "Claude Cowork", and "Claude Cowork Agent". A partner's product should not appear to be Claude Code, Claude Cowork, or another Anthropic product.

Permitted alternatives exist. The team can use "Claude Agent", or "Claude" inside a menu labeled "Agents". If a helper already has its own name, "{YourAgentName} Powered by Claude" is allowed.